**Writing the limitations paragraph of a Claude Tag audit report**

Claude Tag settings control how Claude is configured in an organization's Slack channels. The Claude Tag API can report them; it is in beta (header `experimental-claude-tag-2026-10-21`) and open only to Claude Enterprise organizations. A report built from API calls should say what those calls could not see. The paragraph below is a model to adapt. In it, a Bundle is a named set of access such as connectors and repositories, and a target is one attachment of a Bundle.

> *Limits of this audit.* The data came from the Claude Tag API, which has five known blind spots. (1) Bundle targets name channels and workspaces only. (2) The Bundle list is partial: Bundles that Claude Tag manages on its own, such as one it creates for a channel, are not returned. (3) Channel lists hold only channels that are set up. (4) Some Enterprise Grid workspaces are missing from the workspace list. (5) In channels shared across Grid workspaces, Claude's behavior can differ from the returned values.

A second paragraph should record the manual work. Two of the gaps have a direct remedy in claude.ai: look there for Bundles attached to something other than a channel or workspace, and for Grid workspaces that were never set up. Record the date of each check and who made it.

Gaps 3 and 4 share a cause, since the lists skip whatever isn't set up, but they call for different wording. A missing channel can be reported with its workspace's values, because it follows that workspace. A missing Grid workspace has to be reviewed in claude.ai before the report says anything about it.